**Are the old `usage_report/messages` and `cost_report` endpoints good for anything now, or can I delete that code?**

Keep it if you ever read older history. `GET /v1/organizations/usage_report/messages` and `GET /v1/organizations/cost_report` are legacy Admin API reports, but they have no date floor. The newer Usage and Cost Analytics endpoints (beta) can't start before 2026-01-01 or more than 456 days back, so the legacy reports are the ones to use for those dates. They aren't in the SDKs, so call them with raw HTTP.

Availability depends on your platform. Claude Console organizations get both reports. Claude Models on Google Cloud (Anthropic managed) offers the usage report but no cost report. Claude Platform on AWS has neither one.